**My job feeds in about 400K tokens and may need 100K tokens back. Which current Claude models can handle that?**

Every current recommended model on the Claude API is big enough except Claude Haiku 4.5. That model is limited to a 200K-token context window and 64K output tokens, so your job exceeds both limits. The other 17 offer 1M context and 128K max output: the current Claude Fable, Opus and Sonnet models, Claude Haiku 5.5, and the Claude Mythos models (verified organizations only). To select by size at runtime, filter the Models API list. In the Python SDK, with `client` as your API client, iterating auto-paginates:

```python
[m for m in client.models.list()
 if (m.max_input_tokens or 0) >= 400_000
 and (m.max_tokens or 0) >= 100_000]
```